**Sending a bearer token from Claude Code**

To make Claude Code send your own value in the `Authorization` header, put that value in an environment variable and let Claude Code add the prefix. The text `Bearer `, with its trailing space, is placed in front of the value you provide, so you do not type it yourself. The variable for this job is `ANTHROPIC_AUTH_TOKEN`, and it can go under the `env` key of a `settings.json` file (the token shown is a placeholder):

```json
{
  "env": {
    "ANTHROPIC_AUTH_TOKEN": "your-token"
  }
}
```